Whether an application can read the guidance that an advisor model gives to a Claude Managed Agents (beta) agent depends on the advisor model chosen. The behavior mirrors the result variants of the advisor tool on the Messages API. Models with plaintext results there produce readable text in a session. Models with redacted results, such as Claude Opus 5.6, show the client only a placeholder, whichever client surface is used, although the agent receives the complete advice on the server. That placeholder is the message content `[{"type": "redacted"}]`.